**Q: Python regex to pull text out of XML tags in a Claude reply?**

This helper comes from the Claude Cookbook recipe "Prompting Claude for JSON mode" (March 3, 2024):

```python
import re

def extract_between_tags(tag: str, string: str, strip: bool = False) -> list[str]:
    ext_list = re.findall(f"<{tag}>(.+?)</{tag}>", string, re.DOTALL)
    if strip:
        ext_list = [e.strip() for e in ext_list]
    return ext_list
```

Pass the tag name without angle brackets, along with Claude's reply text. You get back a list holding every string found between that opening and closing tag, so a tag used five times yields five items. The items are still strings; run `json.loads` on them to get dictionaries. Your prompt must first instruct Claude to put its JSON inside those tags, a technique that works on every Claude model.